**WebFetch refused a URL in Claude Code. I assumed the website had rejected my request, but a colleague says it never even got one. Who's right?**

Your colleague may well be right. WebFetch, Claude Code's page-fetching tool, has a domain safety check, and when that check refuses a host, the block comes from Claude Code and the site is not contacted. Claude Code 2.1.359 (January 5, 2027) improved the error for this case so that it states both points: Claude Code itself blocks the host, and the site was not contacted. Read the error text on that version. If it carries that wording, the website played no part in the refusal.